# Worked Example: One Claude Tag Request From Slack to a Warehouse and Back

A user in a Slack channel writes, "@Claude chart last week's signups." The data lives in a warehouse that an admin has added as a connector. The environment is hosted by Anthropic.

1. **The ask.** Tagging Claude starts the task, and a session opens in a thread under the message. A scheduled task starting in the workspace is the other way a channel task begins.

2. **The sandbox.** Claude works in an isolated environment created for this thread, one sandbox per thread, where it can read files, write documents and run code. The warehouse credential is not inside it.

3. **The boundary.** To query the warehouse, the request has to leave the sandbox, so it crosses Agent Proxy, the network boundary separating the sandbox from everything else. Agent Proxy compares the request with the rules an admin configured and decides whether it goes ahead and which credential, if any, accompanies it. Anthropic operates this proxy for Anthropic-hosted environments; a self-hosted Agent Proxy, run in an organization's own network, is a separate thing.

4. **The credential.** The warehouse host matches the connector credential's allowed websites, and no allowed domain takes priority over it (one can over a federated connection). Agent Proxy pulls the credential from the credential store at that moment and attaches it outside the sandbox. After an admin saves a credential, it is never shown again.

5. **The reply.** The warehouse answers, and the chart is posted to the thread by the Claude app. Had the task been to fix a deploy test, any pull request would show the Claude GitHub App as its author.